# Design note: who decides that Claude Code is done?

Running Claude Code with little supervision involves two separate interruptions. One is the permission prompt before a tool call. The other is the end of a turn, when Claude waits for your next message. Different features remove each.

Auto mode, a permission mode, deals with the first. It approves tool calls inside a single turn, yet it never starts a new turn, and Claude stops once it judges its own work complete. The model doing the job is therefore also the one declaring it finished.

`/goal` deals with the second. You state a completion condition, and after every turn a separate evaluator tests it. If the condition isn't yet met, Claude goes into another turn instead of returning control. Completion is thus decided by a fresh model rather than by the one that did the work. The two features complement each other: auto mode eliminates per-tool prompts, while `/goal` eliminates per-turn prompts.

The evaluator's judgments are visible. Every verdict it returns shows in the transcript while the goal is active, Ctrl+O reveals the reason behind a verdict, and the status view carries the most recent reason.

A Stop hook occupies the same moment in the cycle, firing after each turn just as `/goal` does, but it differs in reach and in who judges. A goal is a shortcut scoped to one session: the typed condition is active there and nowhere else. A Stop hook is stored in your settings file and covers all sessions in its scope. It can hand the decision to a script, which gives a deterministic check, or to a prompt, which gives a model-evaluated one.